A litigation paralegal is tracking two related matters for his firm. One is pending in a federal district court and the other in a state court. The partner keeps asking what has been filed in each, and also wants the law behind the claims.

The Midpage Legal Research plugin for Claude covers both requests. On the law, it lets users research US case law, statutes and regulations. On the proceedings, it reaches live dockets, the running records of filings in a case, from federal and state courts alike. A user can review PACER dockets and filings as well as state court ones.

With a Midpage account, which the plugin requires, the paralegal can ask Claude to review the docket and filings of the federal matter, then do the same for the state matter. The plugin's tools include one named `analyzeCaseDocket`.